To stop a direct link to a Claude chat from working, switch the chat from "Public" to "Private". The setting is found by opening the chat's "Share" menu and clicking the visibility dropdown. For example, someone who sent a link to a study group and later wants to withdraw it can make this change to disable the link. Claude calls this unsharing a chat.